**Letting an agent consult notes without editing them**

The editors at a cycling magazine keep shared notes on house style that their agents draw on. Ruben, the managing editor, wants a new headline-checking agent to read those notes and leave them unchanged.

The notes sit in a memory store, and a Managed Agents deployment attaches one through a `memory_store` resource. In the `resources` array of the Claude API's beta `POST /v1/deployments` request, the entry names the store by `memory_store_id`, which starts with `memstore_`. The store must belong to the caller's organization and workspace.

```json
"resources": [
  {
    "type": "memory_store",
    "memory_store_id": "memstore_housestyle01",
    "access": "read_only"
  }
]
```

The `access` value matters here. It defaults to `read_write`, so omitting it would not meet Ruben's goal. Setting `read_only` mounts the store as a read-only filesystem in each session.